Two Zoom Marketplace APIs, List apps and Get an app's user requests, are absent from the classic OAuth scope `marketplace_app:read` and appear in its admin version. That version brings the count to seven APIs, because it keeps all five from the plain read scope. The Zoom plugin in anthropics/knowledge-work-plugins lists it as `marketplace_app:read:admin`, with the description "View marketplace app information for the account".